Consider a role on Claude Platform on AWS whose AWS IAM policy denies `aws-external-anthropic:Archive*`. That deny does not block `POST /v1/vaults/{id}/credentials/{id}/archive`, the route that archives a credential stored in a vault. Likewise, denying `Create*` does not block `POST /v1/vaults/{id}/credentials`, and denying `Delete*` does not block `DELETE /v1/vaults/{id}/credentials/{id}`. All three routes, together with the credential update route `POST /v1/vaults/{id}/credentials/{id}`, are authorized by `UpdateVault`.